**Testing a tunnel, or running without OIDC**

Two situations point to supplying static credentials yourself when you set up an MCP tunnel on Claude Platform, the research preview feature that connects a workspace to private Model Context Protocol servers: you are only testing, or you lack an OIDC identity provider. That option is called manual credentials. If instead SPIFFE, cloud IAM, a Kubernetes cluster or another OIDC provider can vouch for your workload, pick programmatic access, which works through Workload Identity Federation.